**Q: Our model gateway rejects compaction requests. How do I keep long sessions alive after upgrading self-hosted Claude Managed Agents from 0.17.0?**

Configure `compaction.summary_triggers`. Under that setting, add an entry for every model ID, each paired with a token count equal to 60% of that model's context window. To get the number, multiply the context window size by 0.6.

This step is for upgrades from 0.17.0 or earlier, and it isn't limited to gateways. It applies equally when a proxy or the inference provider is the component refusing compaction requests. If you skip it in any of those setups, long sessions fail.